**Odd entries in a Claude Tag Bundle's plugin list**

An entry that isn't a plugin ID at all can appear among a Bundle's plugins, because claude.ai may have stored it. You may also see a plugin that members lost sight of after it was added, or one that no longer loads owing to deletion, content scanning or a hidden marketplace. Each can be returned as is in a later update. They show up because Get Bundle Plugins, in the beta Claude Tag API for Claude Enterprise organizations, returns everything the Bundle holds without pagination and without saying which plugins load.